Devraj maintains the outbound proxy for an engineering consultancy. He is writing a list of the hosts that developers' terminals talk to, with a reason beside each, and `platform.claude.com` has shown up in the logs without an explanation.

The consultancy's developers sign in to an Enterprise Admin Console organization from Claude Code in the terminal. That host handles the life cycle of the sign-in: Claude Code sends the sign-in's own tokens to `platform.claude.com` to complete the sign-in, to renew it, or to end it.

Devraj can note it separately from two other destinations. `api.anthropic.com` receives the token at each settings download and returns that developer's settings. Model requests and their content go to the organization's provider or gateway, or to the provider's base URL if one is set, while the terminal uses the console's connection.